To tell users that an agent in Claude Managed Agents is making progress, an app can watch the session for one particular event and update a spinner or status line when it appears. That event holds no thinking text at all, which means logging it or rendering it will never reveal what Claude was reasoning about. Its name is `agent.thinking`, and despite the name, it serves as a progress signal and not as a channel for reading Claude's thoughts.